**Q: I'm filtering scheduled deployments by creator on self-hosted Claude Managed Agents and getting the whole company's list back. What am I missing?**

Check the betas on your request. The filter needs both `managed-agents-2026-04-01` and `self-hosted-2026-12-01`; otherwise the server lists everyone's scheduled deployments.

The filter itself is the `created_by_ids[]` query parameter. Its value is the person's subject, percent-encoded. You find the subject in your identity provider, where it is the `sub` claim unless `subject_claim` is set to another claim.

To list the scheduled deployments created with the server API key, use `server` as the subject. Review that list when a departing person had the key. Before archiving a person's scheduled deployments, confirm that each result names that person as its creator.